A university student wants to build a slide deck for a club fundraiser. He pays nothing for Claude, while his roommate has a paid subscription, and he assumes he will need to borrow the roommate's account to make any design work.

Borrowing isn't necessary, because Claude Design is available on the Free plan. The full list of plans is Free, Pro, Max, Ultra, Team, and Enterprise.

Claude Design now lives inside Claude, so he should start his deck there, where a new design, design system, or slide deck is created as an artifact. The older standalone site, claude.ai/design, closes on December 14, 2026. If his club later worked in a Team or Enterprise organization, an owner would need to check that artifacts and design systems are turned on; on Enterprise plans, design systems are off by default.